A volunteer who maintains a community choir's rehearsal-reminder bot writes help notes for whoever comes next. Her screenshots show menus that a fellow volunteer can't find on his own screen, although both opened the same Azure site.

The Foundry portal, where Claude in Microsoft Foundry is managed, has two layouts, and the **New Foundry** toggle decides which one appears. Her notes should cover both:

- **Toggle on (new portal):** select **Discover** in the upper-right navigation, then **Models** in the left pane, to find Claude models. Select **Build**, then **Models**, to open an existing deployment.
- **Toggle off (classic portal):** open **Model catalog** in the left pane to find and deploy a model. Open **Models + endpoints**, under **My assets**, to view deployments and their endpoint details.

The first line of her notes now tells the reader to check the toggle's position.